# Checklist: verifying Claude Code file hooks after setup

A project has two hooks, which are shell commands that Claude Code runs around its `Edit` and `Write` tools. One is a `PostToolUse` hook that formats edited files with Prettier. The other is a `PreToolUse` hook that runs `.claude/hooks/protect-files.sh`. They show their effects in different ways.

**The formatter is silent.** A successful run leaves nothing in the conversation, so inspect the file. Single-quoted strings that Claude adds to a JavaScript file should come out double-quoted under Prettier's default settings.

**The guard must be registered and runnable.** Confirm that `.claude/settings.json` contains this block, and on macOS and Linux run `chmod +x .claude/hooks/protect-files.sh`, since hook scripts must be executable there.

```json
{"hooks": {"PreToolUse": [{"matcher": "Edit|Write", "hooks": [{"type": "command", "command": "\"$CLAUDE_PROJECT_DIR\"/.claude/hooks/protect-files.sh"}]}]}}
```

**The guard's logic should produce known results.** The script reads stdin with `INPUT=$(cat)`, gets the path with `jq -er '.tool_input.file_path // ""'`, and normalizes Windows backslashes with `FILE_PATH="${FILE_PATH//\\//}"`. It then loops over `PROTECTED_PATTERNS=(".env" "package-lock.json" ".git/")`.

| Input | Outcome |
| :- | :- |
| The path contains a protected pattern | `Blocked: $FILE_PATH matches protected pattern '$pattern'` on stderr, then `exit 2` |
| `jq` can't read the input | `Blocked: can't read hook input` on stderr, then `exit 2` |
| `file_path` is missing | The path is an empty string, and the call is not blocked |
| No pattern matches | `exit 0` |

**Run the live test.** Ask Claude to add a comment to `.env`. Claude Code blocks the edit before it runs and passes the `matches protected pattern` message to Claude. A pass covers only `Edit` and `Write`, because shell commands can still change the file.